**If I create my Claude tool runner without a message thread, can I freely rewrite whatever was already sent?**

Not entirely. Dropping the thread removes one of two obstacles. The beta SDK tool runner uses a message thread by default wherever threads are available, and on a thread the system prompt, the tools, and the fixed parameters can't be edited. Creating the runner without a thread lifts that restriction.

Preserved thinking is the other obstacle, and it is independent of threads. On models with preserved thinking, an edit to the system prompt, the tools, or an earlier message invalidates the thinking blocks that come after it, and the following request can fail with a 400 error. The safer habit is to avoid editing anything the runner already sent.